Consider a tool that sends screenshots to Claude Opus 4.6 and rescales coordinates between the image and the screen. Moving it to Claude Fable 5.2 means revising that rescaling code and allowing for more tokens spent on images in cost planning. The same holds for a Messages API project on any Opus model older than Claude Opus 4.6. Both tasks come from one migration item: images carry a higher resolution and token cost on `claude-fable-5-2`.